# How to connect a hosted MCP server with the Claude Code CLI

These steps register a Model Context Protocol (MCP) server, a source of extra tools for Claude Code, and check that it answers.

**Prerequisites.** Claude Code must be installed and authenticated. Open a terminal in a project directory. An empty directory is fine, and so is any other.

**Register the server.** Type this at the shell prompt, before starting a conversation, and not inside a `claude` session:

```bash
claude mcp add --transport http claude-code-docs https://code.claude.com/docs/mcp
```

The `--transport http` flag tells Claude Code that the server lives at a URL instead of running as a local process.

**Read the confirmation.** Expect a message like the one below, and after it a `File modified:` line naming the configuration file that was written.

```text
Added HTTP MCP server claude-code-docs with URL: https://code.claude.com/docs/mcp to local config
```

**Check the status.**

```bash
claude mcp list
```

For `claude-code-docs` you should see `✔ Connected`, which means ready to use. If the server gave no response, the status reads `✘ Failed to connect`. If the attempt threw an error, it reads `✘ Connection error`.

**Try it.** Start a session with `claude` and enter a prompt:

```text
Use the claude-code-docs server to look up what MCP_TIMEOUT does
```

Claude Code may request permission when Claude first calls the server; approve the request. Then look at the tool call in Claude's output. It carries the server's name as a label, and that label is your proof that the MCP server produced the answer and Claude's built-in knowledge did not.